**Q: I wrote my first Claude Code skill and saved it as `.claude/skills/deploy.md`. Running `/skills` doesn't list it. Do I have to register it somewhere?**

The cause is the file layout. In Claude Code a skill is a folder that contains a file called `SKILL.md`. A loose Markdown file placed directly in `.claude/skills/`, like your `deploy.md`, doesn't appear in `/skills`.

Create a folder with the skill's name and move your content into `SKILL.md` inside it:

```text
.claude/skills/deploy/SKILL.md
```

The general pattern is `.claude/skills/name/SKILL.md`. Once the file is in that position, check `/skills` again, which lists the available skills from project, user, and plugin sources.